A gross pay figure that silently leaves out a shift looks final, and an owner who trusts it ends up approving an incomplete check. That can happen when an employee clocks in, never clocks out, and the hours for the shift are unknown. To prevent it, the run sheet format in the payroll-prep skill of Anthropic's Small Business plugin instructs Claude: "When a shift has unknown hours, say what the gross excludes."